**Troubleshooting a Claude-based eval grader in Python**

This entry covers the model-based grader from the Claude Cookbook recipe "Building evals" (March 3, 2024), in which Claude judges an answer against a rubric, a written description of a correct answer.

**Symptom: `ValueError: Did not find <correctness></correctness> tags.`**

The error comes from this function, where `build_grader_prompt` creates the messages and `get_completion` returns Claude's reply as text:

```python
def grade_completion(output, golden_answer):
    messages = build_grader_prompt(output, golden_answer)
    completion = get_completion(messages)
    pattern = r"<correctness>(.*?)</correctness>"
    match = re.search(pattern, completion, re.DOTALL)
    if match:
        return match.group(1).strip()
    else:
        raise ValueError("Did not find <correctness></correctness> tags.")
```

It is raised when the regular expression finds no match in the completion. Check that your grader prompt still requests both steps: reasoning about the rubric inside `<thinking></thinking>` tags first, and then 'correct' or 'incorrect' inside `<correctness></correctness>` tags. The tag name in the prompt has to be the one in the pattern.

**Symptom: the grades contain no reasoning.**

This is intended. The function extracts the text between the `<correctness>` tags, strips the surrounding whitespace, and discards the thinking. To see the reasoning, print `completion` before the extraction.

**Symptom: you cannot tell whether the labels are trustworthy.**

The only way to learn whether a model-based grader suits a task is to try it. Run it and read some samples to see whether the task is a good candidate.

**Symptom: the score says little about real use.**

Look at the questions. An eval should be specific to your task whenever possible, and its spread of questions and difficulty levels should approximate what occurs in real life.